**Does upgrading the Helm charts take care of the dispatcher's certificate too, or is that a separate job? Running self-hosted Claude Managed Agents on Kubernetes.**

The certificate has its own renewal procedure, which reuses part of the install. Return to the install step named "Create the sandboxes' namespace and certificate." Repeat its `openssl` command and the two `kubectl` commands that come after it. Then restart the dispatcher, which is the deployment that polls the server for work and assigns a sandbox pod to each session:

```bash
kubectl -n cma rollout restart deployment/cma-dispatcher
```

The certificate is valid for 825 days, and you should finish these steps before it expires. The environment key follows a different schedule, 365 days, and a different procedure.